The month-end close is three days away, and Darnell, a finance operations lead, is tempted to take a spreadsheet example from Anthropic's GitHub and use it on the real books without a trial run. He assumes it will behave exactly as written.

The README of the anthropics/skills repository warns against that assumption. Skills are folders of instructions, scripts and resources that Claude loads for specialized tasks, and the disclaimer says in bold: "These skills are provided for demonstration and educational purposes only." Some of the capabilities may be available in Claude, but the implementations and behaviors a user receives from Claude may differ from what the skills show. They are meant to illustrate patterns and possibilities.

The README's instruction is direct: "Always test skills thoroughly in your own environment before relying on them for critical tasks." Darnell should run those tests in his own setup before the close depends on the skill.